**New to this: where do I get the value for `environment_id` when a Claude Tag workspace uses a restricted runner pool?**

Read it from the data source. In the Anthropic Terraform provider for Claude Tag (the Claude Tag API is in beta and open to Claude Enterprise organizations only), the `anthropic_beta_claude_tag_slack_workspace` data source returns the pool's ID in `settings.environment_id`. The channel data source, `anthropic_beta_claude_tag_slack_channel`, does the same for a channel.

The ID starts with `ccpool_`. Whenever a channel or workspace stores a restricted runner pool, its resource has to set `environment_id` to that exact ID. Omitting the setting isn't an option, because Terraform clears an `environment_id` that you leave out, and an apply that would clear or change a restricted pool's ID fails with `runner_pool_restricted`.